# Adversarial verification of subagent results

When an orchestrating model delegates work, it receives claims that it did not check. Anthropic's Python orchestration mode example for the Claude API, which runs `claude-opus-5-6` and lets the model fan tasks out through a Workflow tool, assigns every result a second subagent whose task is to break it.

The verifier's prompt, built by `verify_prompt_for(subtask, result)`, opens with these instructions and then appends the subtask and the result:

```python
"Adversarially verify the subagent result below: try to REFUTE it. Re-derive the "
"claims yourself with bash rather than trusting the result, and look for evidence "
"that contradicts them. Default to refuted if uncertain. Call report_findings with "
"summary 'refuted: <why>' or 'confirmed: <why>', citing the file:line or command "
"output that decided it.\n\n"
```

`report_findings` is the tool with which a subagent delivers its report. Because doubt is to be counted as refutation, a `refuted` verdict may reflect uncertainty, and the cited line or command output shows what decided it.

Both waves share one thread pool and one helper:

```python
def run_one(prompt: str) -> str:
    try:
        return journaled(prompt, lambda: run_subagent(model, prompt))
    except Exception as error:
        return f"(subagent failed: {type(error).__name__}: {error})"

with concurrent.futures.ThreadPoolExecutor(max_workers=MAX_CONCURRENT) as pool:
    results = list(pool.map(run_one, subtasks))
    verify_prompts = [
        verify_prompt_for(task, result) for task, result in zip(subtasks, results)
    ]
    verdicts = list(pool.map(run_one, verify_prompts))
```

`journaled` reuses a stored result for an identical prompt. A worker or verifier that raises becomes a string and the run goes on; `run_workflow` signals `is_error` only when it has no usable subtasks.

Refuted results are kept. The returned string places each `[agent N: task]` result above its `[verify N]` verdict so the orchestrator can weigh the two together. Subagent bash commands run locally without a sandbox.